**I turned on required SSO for our Claude Enterprise org before finishing role setup and now a bunch of people are locked out. How do I fix it?**

Enforcing SSO early locks out everyone who hasn't been provisioned yet, and those users have no way to get back in on their own. If an Owner can still sign in, that Owner can usually turn off the "Require SSO for Claude" setting. Otherwise, contact Support. Before you enforce SSO again, finish and test two things: your groups and mappings, and your role-based access control (RBAC) roles. Enforcement should come only after both are fully configured and tested.